Writing a prompt that points an agent at cloned code requires knowing where the clone sits. In Claude Managed Agents (beta), a mounted GitHub repo is placed by default under `/workspace/`, in a directory named after the repository, so one called `billing` appears at `/workspace/billing`. A different directory can be requested through the optional `mount_path` field of the `github_repository` resource, as in this TypeScript entry:

```ts
{
  type: 'github_repository',
  url: 'https://github.com/owner/billing',
  authorization_token: process.env.GITHUB_TOKEN,
  mount_path: '/workspace/src',
}
```